The developer at a print shop renewed the certificate for Claude's link to the job queue by moving the new files into place with `mv`. The files on disk are new, but the log shows neither a reload nor an error.

On a Docker Compose install of an MCP tunnel in Claude Enterprise with your own certificates, the proxy doesn't see a file that `mv` or `install` replaced. The files should be copied over the old ones with `cp`, from the install's deployment directory:

```bash
sudo cp /path/to/tls.key data/tls.key && sudo cp /path/to/tls.crt data/tls.crt
```

Here `/path/to` stands for the directory holding the new key and certificate. Written this way, the files load with no restart, and the `mcp-proxy` log shows `TLS certificate reloaded` within 2 minutes.

Since this developer already used `mv`, the remedy is to create both containers again. They start with the new files.